`/code-review` changed its focus in version 0.3.352 of the Claude Agent SDK for TypeScript. On Opus 5.5 and Fable below max effort, the command began to look for missed bugs and to hide minor findings. Passing `--include-nits` or `--include-pre-existing` shows the hidden findings:

```
/code-review --include-nits
/code-review --include-pre-existing
```